**Is `budget_reached` terminal in Claude Managed Agents?**

No. A `session.status_idle` event whose `stop_reason` is `budget_reached` leaves the Claude Managed Agents session (one run of an agent) able to continue. Only two actions resume it: changing the budget or removing the budget. The client's event loop treats the value like any stop reason other than `requires_action` and breaks on it. Code that runs after the loop should therefore not assume that leaving the loop means the session ended for good.